While packaging a seating-chart procedure as a skill, a wedding-planning app's developer writes a 1,400-character summary covering every venue type. The summary is meant for the `description` field of the skill's `SKILL.md` file.

That is too long for the defaults of a self-hosted Claude Managed Agents server, which limits two fields of the file:

| Field | Setting | Environment variable | Default |
| --- | --- | --- | --- |
| `name` | `skills.max_name_chars` | `CMA_SKILLS__MAX_NAME_CHARS` | `64` |
| `description` | `skills.max_description_chars` | `CMA_SKILLS__MAX_DESCRIPTION_CHARS` | `1024` |

Both limits count characters. The developer can trim the description to 1024 characters, or raise `skills.max_description_chars` in the server's YAML settings file and restart. A name such as `seating-chart` is far below 64 characters. If longer names are ever needed, `skills.max_name_chars` can go up to its maximum of `255`.